**How server-side fallback depends on the refusal category**

Server-side fallback is the Claude API option for having a declined request retried on another model without retry code in the application. The refusal category can stop it in two separate ways. Certain categories are excluded, and server-side fallback never retries them. Separately, when server-side fallback is set to `"default"`, some categories have no recommended model. Either way the caller receives the refusal, and may retry on another model in its own code only if the category allows it.